**First time doing this. In a Legacy ZDR org, is accepting the data retention terms a separate process from attaching our encryption key?**

It's part of the same step. For a legacy zero data retention (Legacy ZDR) organization on Claude Platform, customer-managed encryption key (CMEK) setup starts with choosing your setup page. Its attach step covers three actions:

- switching the workspace to **Standard data retention** (30 days)
- attaching your key
- accepting the data retention terms

Settle which workspace gets the key before you reach that step, because retention can't be turned off for the workspace after the key is attached. The organization's other workspaces remain on Legacy ZDR.